A car-dealership follow-up writer uses `/v1/chat/completions` and bills each dealer for its Claude calls. The team wants a dashboard that counts refusals by precise cause, yet codes such as `user_profile_not_billable` never appear in the responses.

That endpoint doesn't send the error codes of linked billing (Claude Platform OAuth, beta, Claude API). Its refusals set `error.type` to `invalid_request_error` and put the error type, for instance `billing_error`, in `error.code`.

The dashboard should therefore group on the HTTP status plus `error.code`. This grouping is coarser than the team hoped: the two `402` errors look alike on `/v1/chat/completions`, and so do the `403` errors, so whoever investigates must work through every error that fits. A `401` for an access token is different, since it arrives in the `/v1/messages` form. On `/v1/messages`, the specific code is available in `error.details.error_code`.